**The `typ` header and access tokens in MCP**

A token's `typ` header helps a protected Model Context Protocol (MCP) server accept only access tokens; it should never accept an ID token. If the authorization server follows RFC 9068, check that `typ` is `at+jwt` or `application/at+jwt`. The example servers in the MCP authorization guide omit this check, because many authorization servers use another value, so add it when your authorization server follows that RFC.